"How was this model tested for safety before release?" asks the co-founder of a small game studio. The studio voices the characters in its fantasy adventure with Claude Sonnet 5 through the Claude API, and players will type whatever they like to those characters. The developer who built the dialogue engine has so far answered from forum posts and his own afternoon of trial prompts.

Anthropic's own account is the Claude Sonnet 5 system card, a document that covers the safety evaluations and the deployment decisions for that model. It is published on Anthropic's main site:

https://www.anthropic.com/claude-sonnet-5-system-card

The developer can send the co-founder that link and read the evaluations alongside his own trials. This card concerns Claude Sonnet 5 (`claude-sonnet-5`, released June 30, 2026). That model is now legacy, and Anthropic suggests considering a migration to Claude Sonnet 5.6, the current Sonnet model.